A commit-message generator built on Claude has 400 test diffs, too many to afford in every tuning round. Its maintainer planned to keep the first 60 in the folder.

When an eval hill-climb (rounds of changing the app and rerunning a fixed eval) needs a smaller set, the cases to keep are the discriminating ones. The baseline run identifies them. For each case, compute the cross-rep variance, which is how much the score differs between repeated runs of that case. Rank the cases by it and keep the top K, here 60. Those 60 then run in every round. Trimming carries an obligation at the end: the full 400 diffs must be run on both the baseline and the winning configuration to confirm the result. The maintainer includes those confirming runs in the plan that gets approved.